Kwame, a privacy lawyer, is used to data protection agreement (DPA) reviews in which he must first settle whether his side is the controller or the processor. Turning to an AI supplier's contract, he expects a similar question about which seat he occupies. The vendor-ai-review skill in Anthropic's ai-governance-legal plugin, from the claude-for-legal repository, has no such choice to make. Its direction is always the same: the user's team is the deployer or buyer, reviewing the terms that the vendor offers. The skill contrasts this with the controller/processor question in a DPA review and says "there's no flip." What does vary, according to the skill, is the input, meaning the kind of document the vendor has provided.